**How does code running on AWS authenticate to the Claude API with federation?**

*We run services on Lambda and ECS, and I've heard that AWS workloads can use their AWS identity to call the Claude API. What's the recommended way?*

Use Workload Identity Federation (WIF). Your workload obtains an OpenID Connect (OIDC) identity token signed by AWS and exchanges that token to authenticate to the Claude API. The recommended way to get the token is the `GetWebIdentityToken` API of AWS STS (Security Token Service). That call works anywhere the workload has AWS credentials, which includes Lambda, EC2, ECS, and EKS. Both your Lambda functions and your ECS tasks can therefore follow this recommended path.